Some prompts sent to a Go backend are trivial and others need careful reasoning, so one fixed amount of thought suits them unevenly. With Claude 4.6+ models, the Claude API can let the model judge dynamically whether to reason internally and at what length, while the developer steers the cost-quality trade-off through the `effort` parameter. That mode is called adaptive thinking. It is the recommended choice for Claude 4.6+, and the Anthropic Go SDK exposes it through the `Thinking` field of `MessageNewParams`.